Two people configured tracing for the same Python worker. One passed arguments when constructing the Claude client, and the other set environment variables in the deployment manifest. Mei, who inherited the service, can't tell which settings are actually in force and has been comparing both files by hand. The `anthropic` Python SDK reports the result directly through `client.open_telemetry`, which shows the OpenTelemetry tracing settings after constructor arguments and the `ANTHROPIC_OPEN_TELEMETRY*` environment variables merge.

```python
print(client.open_telemetry)
```

The output is a dictionary with a `propagation` value and a `traces` entry containing `enabled`, `content_mode` and `max_content_bytes`. Printing it inside the running deployment shows the effective configuration in one line. SDK tracing is in beta, and span names and attributes can change between versions.